**Where does shutdown logic go when a Managed Agents webhook handler runs on FastAPI and uvicorn?**

*I have an async routine that cancels in-flight worker tasks. Will uvicorn call it the moment SIGTERM arrives?*

Not immediately. Await the routine from the ASGI lifespan shutdown, which in FastAPI is the code after `yield` in the lifespan. Uvicorn runs that hook on SIGTERM, but it first lets open requests finish. Set `--timeout-graceful-shutdown` to put a bound on that wait.

The delay matters for self-hosted Claude Managed Agents workers (beta), because Anthropic's sample Python handler keeps the webhook request open while it awaits the queued work. The routine in question is:

```python
async def shutdown() -> None:
    for task in inflight:
        task.cancel()
    await asyncio.gather(*inflight, return_exceptions=True)
```

`inflight` is the set of tasks currently running work items.